Before anything gets built, a museum educator wants to see in one place what her new plugin will contain and what has been left out, so she can object early.

The create-cowork-plugin skill in Anthropic's knowledge-work-plugins repository has Claude present a component plan table in Phase 2, Component Planning. Its columns are Component, Count and Purpose, and it also lists the component types that Claude decided not to create. The skill's example looks like this:

```
| Component | Count | Purpose |
|---|---|---|
| Skills | 3 | Domain knowledge for X, /do-thing, /check-thing |
| Agents | 0 | Not needed |
| Hooks | 1 | Validate writes |
| MCP | 1 | Connect to service Y |
```

Claude gets her confirmation or adjustments before proceeding, and the phase ends with a confirmed list of components to create.